Suppose a Console Admin deletes a Claude Console organization and realizes two days later that it was a mistake. The account data can still be recovered, because the restoration window runs for seven days from the deletion. The route to recovery is contacting Anthropic's Support team, which can restore the data during that window but not after it closes.